**Declaring dependencies in `SKILL.md`**

`SKILL.md` is the place to list the packages that an Agent Skill requires. Listing them is one of two duties for the author. The other is to verify, against the code execution tool documentation, that each listed package is available. Verification matters most on the Claude API, where the code execution environment has no network access and allows no runtime package installation, so a missing library cannot be added while the Skill is running.